Two machines matter on upgrade night at a podcast network: a Linux host that pulls container images only from the company's own registry copy, and the release engineer's workstation, where downloads are verified first. The software being upgraded connects Claude to the episode-scheduling tools, and the engineer assumes that the internal copy covers both machines.

It covers only one job. For installing and upgrading the Claude Enterprise MCP tunnel stack, Helm, cluster nodes, and Docker need 443 TCP to `us-docker.pkg.dev` or to your own registry mirror, so the host's mirror is acceptable. Verification before an install or upgrade is done with cosign, and cosign's destinations are `us-docker.pkg.dev` and `tuf-repo-cdn.sigstore.dev`, both on 443 TCP. The workstation that runs cosign needs outgoing access to those two hostnames before the upgrade begins.